**Dropping a tool from the request mid-conversation**

*We trim our `tools` array between requests. Claude called `run_tests`, and our next request no longer lists it. Can that call still get a "still running" answer?*

It can't. On the Messages API, a call can be async, meaning answered with a `tool_result` whose `status` is `"running"`, only when its tool is a custom tool that the request defines. A call whose tool the request no longer defines doesn't qualify.

Leave the definition in `tools` alongside the wait tool. The definition itself needs no changes for async use:

```json
[
  {
    "name": "run_tests",
    "description": "Run the test suite of one package. A run takes minutes.",
    "input_schema": { "type": "object", "properties": { "package": { "type": "string" } }, "required": ["package"] }
  },
  { "type": "wait_20261101", "name": "wait" }
]
```